**`prefersBorder: false` in an MCP App UI resource**

`prefersBorder` is a field of the `_meta.ui` object on an MCP App's UI resource. Setting it to `false` requests a borderless frame, so the host doesn't wrap the widget in its own bordered card. Claude web is already borderless by default, but other hosts differ, and stating the value explicitly keeps the app portable.

```ts
_meta: {
  ui: {
    prefersBorder: false,
  },
},
```